Edge-case handling in Claude ticket routing means telling the model, inside the prompt, how to treat tickets that it might misclassify. This applies to a classifier such as Anthropic's example, which runs on `claude-haiku-5-5`. Three known cases are customers who make implicit requests, customers whose dissatisfaction draws attention away from their intent, and interactions that contain multiple issues. A deployment might have other cases of its own. For each one, consider adding explicit instructions or examples that show the desired handling.